**What comes before the first Zoom Video SDK call in C++**

Before a C++ program creates its Zoom Video SDK for Windows object, the example in the partner-built Zoom plugin's `video-sdk/windows` skill sets up a short preamble. It brings in the Windows header, then the SDK's API, interface and delegate interface headers, and finishes with the namespace macro `USING_ZOOM_VIDEO_SDK_NAMESPACE`.

```cpp
#include <windows.h>
#include "zoom_video_sdk_api.h"
#include "zoom_video_sdk_interface.h"
#include "zoom_video_sdk_delegate_interface.h"

USING_ZOOM_VIDEO_SDK_NAMESPACE

IZoomVideoSDK* video_sdk_obj = CreateZoomVideoSDKObj();
```